Having adopted only some of the recommended habits for working with Claude is an acceptable place for a team to be. What the exercise asks for is an account of what is happening now: a tick beside each thing you and your team already do with Claude in the selected channel. This is how the habit checklist in Claude Academy's "Introduction to Claude Tag" course is completed.